"Call Claude from Apple's Foundation Models framework" is an entry on the claude.com changelog dated June 9, 2026. The entry is labeled Beta. It lists the department as Engineering and the account type as API. Its subject is a new Swift package that puts Claude behind the same API as Apple's on-device model.